**My marketplace entry lists one version and the plugin's `plugin.json` lists another. I figured the marketplace wins, since it's the catalog. Right?**

It's the other way round: in Claude Code, the plugin's own `plugin.json` is authoritative at install time. When you run `claude plugin validate .` in the marketplace directory, it validates entries whose `source` is a local path and flags the mismatch:

```text
Entry declares version "<a>" but <path>/plugin.json says "<b>"
```

This is a warning, not an error. To resolve it, change the `version` in the marketplace entry so it matches the value in `plugin.json`, then run the validator again to confirm that the message is gone.